**Q: I set `client_id_metadata_document_supported` to true, yet Claude still tries dynamic registration against my server. What's missing?**

Most likely the second value. Claude normally selects a Client ID Metadata Document (CIMD) for a remote MCP server only when your authorization server metadata advertises two things together: the support flag, and `"none"` among the entries of `token_endpoint_auth_methods_supported`.

```json
{
  "client_id_metadata_document_supported": true,
  "token_endpoint_auth_methods_supported": ["none"]
}
```

If either one is absent, Claude normally falls back to Dynamic Client Registration (DCR), which needs a `registration_endpoint`. The `"none"` entry is required because, in this case, Claude's CIMD client authenticates at your token endpoint as a public client. A separate path exists when your metadata lists `private_key_jwt`, but outside Enterprise Managed Auth exchanges Claude uses it only for some servers.